The message `invalid address` on an Anthropic OpenTelemetry destination covers two cases: the hostname doesn't exist, or the address isn't publicly routable. Other failures show up as, for example, `timeout`, `connection failure`, `TLS failure`, `temporary DNS failure`, `redirect (status 301)`, or `HTTP error (status 503)`. None of these messages reveals TLS details, a network address, a header value, or the response body from the endpoint. The description of the latest failed delivery is found in `last_error`, under `delivery_health.traces` of the Anthropic Terraform provider's `anthropic_telemetry_destination` resource.